**Is there a minimum Java SDK version for looping over a Managed Agents stream with a plain for-each?**

Yes: version 3.3.0. The Anthropic Java SDK (`com.anthropic:anthropic-java`) supports direct iteration over a Claude Managed Agents session's event stream from 3.3.0 onward. This is the pattern that carries the requirement:

```java
try (var stream = client.beta().sessions().events().streamStreaming(session.id())) {
    for (var event : stream) {
        if (event.isSessionStatusTerminated()) break;
    }
}
```

A project pinned to an earlier release has to upgrade before using `for (var event : stream)`. In Maven, a dependency such as the following meets the requirement:

```xml
<dependency>
    <groupId>com.anthropic</groupId>
    <artifactId>anthropic-java</artifactId>
    <version>3.24.0</version>
</dependency>
```